**Finding when a federation issuer changed, and by which actor**

Creation, update and archiving each have a time field and an actor field on the federation issuer in the Claude API's sample list output. Creation uses `created_at` with `created_by_actor_id`, update uses `updated_at` with `updated_by_actor_id`, and archiving uses `archived_at` with `archived_by_actor_id`. They appear on the issuer inside `data` in the example response of List Federation Issuers, the beta endpoint `GET /v1/organizations/federation_issuers`, which omits archived issuers by default.